**Troubleshooting guide: Zoom RTMS connections that drop or fail to authenticate**

These checks come from the RTMS webhooks reference in the Zoom plugin for Claude, kept under `partner-built/zoom-plugin` in Anthropic's knowledge-work-plugins repository.

**Does the stream disconnect at random?** Look at webhook response time first, which the reference ranks as the #1 cause. Each RTMS stream allows only 1 connection. When your handler is slow, Zoom treats the delivery as failed and retries, the retry opens a second connection, and the second connection displaces the first. Search for this pattern, which the reference labels wrong:

```javascript
app.post('/webhook', async (req, res) => {
  await heavyProcessing(req.body);  // Zoom may retry while waiting!
  res.status(200).send();
});
```

Replace it with an immediate 200 followed by asynchronous handling:

```javascript
app.post('/webhook', (req, res) => {
  res.status(200).send();
  handleRTMSEvent(req.body);
});
```

**Is the stream for a Video SDK session?** Zoom signals a ready session stream with `session.rtms_started`, whose `object` holds `session_id`, `rtms_stream_id`, `server_urls` and `signature`. Three things differ from meetings and are worth checking:

1. *Identifier.* The payload has `session_id` rather than `meeting_uuid`, and the HMAC signature has to use `session_id` in its place.
2. *Credentials.* Authentication uses the SDK Key/Secret, not an OAuth Client ID/Secret.
3. *App type.* The Zoom Marketplace app has to be a Video SDK App, not a General App.

The WebSocket protocol is not among the differences. Once a Video SDK connection is established, it is identical to the one used for meetings.